A customer-managed encryption key protects two kinds of Claude Enterprise MCP tunnel data: tunnel names and certificate authority (CA) certificates, provided the organization adds them while the key is active. Other tunnel data stays under Anthropic's key even when customer-managed keys are in use. That group is made up of the names of the organization's tokens, certificate fingerprints, and connector URLs.